**What's the unit of scope for EFS on Claude Platform: key, model, request?**

The workspace. Enterprise Frontier Safeguards (EFS) is beta Zero Data Retention for eligible organizations using Claude's most capable models, such as Claude Fable 5.2. From the point it takes effect for a workspace, each request there is under EFS, whichever model the request names. A key matters only because the Developer API key or workspace ID you send selects the workspace.

One boundary applies: EFS covers Messages API requests, but it leaves out data that Claude Platform features store for their own use. Code execution containers, Files API uploads, Batch API results, and Claude Managed Agents sessions are examples of what falls outside it.